**Reference: availability and data retention for structured outputs**

Structured outputs make Claude's responses follow a schema. The feature set includes JSON outputs (`output_config.format`) and strict tool use (`strict: true` on tools), and its status is stable.

**Platforms.** The status is stable on each of these:

| Platform | Status |
|---|---|
| Claude API | stable |
| Amazon Bedrock | stable |
| Amazon Bedrock (bedrock-runtime) | stable |
| Claude Platform on AWS | stable |
| Claude Models on Google Cloud (Anthropic managed) | stable |
| Claude Models on Google Cloud (Google managed) | stable |
| Microsoft Foundry | stable |

**Models.** Twenty models are supported. In the Opus family they are claude-opus-5-6, claude-opus-5-5, claude-opus-5, claude-opus-4-8, claude-opus-4-7, claude-opus-4-6 and claude-opus-4-5-20251101. Sonnet support covers claude-sonnet-5-6, claude-sonnet-5-5, claude-sonnet-5 and claude-sonnet-4-6. The two Haiku models are claude-haiku-5-5 and claude-haiku-4-5-20251001. Fable contributes claude-fable-5-2, claude-fable-5-1 and claude-fable-5. The Mythos models are claude-mythos-5-2, claude-mythos-5-1, claude-mythos-5 and claude-mythos-preview.

**Zero data retention.** Eligibility for zero data retention (ZDR) is qualified, and restrictions apply to Covered Models. Neither your prompts nor Claude's outputs are stored. The one item that is cached is the JSON schema, which is kept for up to 24 hours since its last use. Strict tool use runs through the same grammar pipeline, so the same terms cover it.